**Q: I tweaked some files in a marketplace plugin on my machine. Will the next update in Cowork silently wipe out my changes?**

It won't happen silently. Cowork looks for plugin updates in the marketplace that each plugin came from, whether that's Anthropic's official catalog or another marketplace, such as a Git repository you added. When you've edited a plugin's files locally, Cowork detects the change and warns you before an update would overwrite it.

Take the warning seriously, because it means the update would replace what you edited. Seeing it before the overwrite gives you the chance to keep a copy of your changes if you still want them.